A maintenance planner has inherited a plant model built by a colleague who left, and she cannot tell how it is organised. She needs a description in ordinary words. The explain-model component of the Timebase Atlas plugin, listed on the Claude marketplace, reads a Timebase Atlas domain or library and explains its structure in plain language. Its explanation includes the type hierarchy, what each type carries and how the types relate to one another. It also covers which libraries the model builds on, libraries being shared sets of reusable definitions that several domains import. With explain-model, the planner can learn the shape of the inherited model before she relies on it.